`text_editor_20250728` has no single token overhead. This version of the text editor tool, with which Claude views, creates and edits files, needs a number of additional input tokens that is set by the model. Claude 4.7 and later models need 974, whereas Claude 4.6 and earlier models need 745. A request to `claude-opus-4-7` therefore falls in the higher group, and one to `claude-opus-4-6` falls in the lower group.